`client.Beta.Organization.ClaudeCode.ManagedSettings.RBACGroupDefault` is a beta service in the Anthropic Go SDK for the RBAC (role-based access control) group default of Claude Code managed settings. It has two methods only, `Get` and `Update`, and neither accepts an ID. `Get` sends GET and `Update` sends POST to /v1/organizations/claude_code/managed_settings/rbac_group_default. Both return `*anthropic.BetaClaudeCodeRBACGroupDefaultManagedSettings`.

```go
client.Beta.Organization.ClaudeCode.ManagedSettings.RBACGroupDefault.Get(ctx context.Context, query anthropic.BetaOrganizationClaudeCodeManagedSettingRBACGroupDefaultGetParams) (*anthropic.BetaClaudeCodeRBACGroupDefaultManagedSettings, error)

client.Beta.Organization.ClaudeCode.ManagedSettings.RBACGroupDefault.Update(ctx context.Context, params anthropic.BetaOrganizationClaudeCodeManagedSettingRBACGroupDefaultUpdateParams) (*anthropic.BetaClaudeCodeRBACGroupDefaultManagedSettings, error)
```